To get contracts ready for a bulk-review tool such as Kira or Luminance, the documents are picked from the virtual data room (VDR) inventory, the clause types to extract are taken from the practice-level `CLAUDE.md`, and the materiality threshold is noted for filtering what the tool returns. This preparation opens a four-step sequence that continues with loading or instructing the loader, quality-checking the output, and a judgment layer. The sequence belongs to `ai-tool-handoff`, a skill in Anthropic's corporate-legal plugin within the `claude-for-legal` repository.